**Pasting an image fails on Linux**

When a Linux user presses Ctrl+V in Claude Code and the image cannot be read from the clipboard, a message appears. Starting with Claude Code 2.1.332 on November 25, 2026, that message was made more useful by pointing to the package the user should install, which is either `xclip` or `wl-clipboard`.